After a dependency upgrade, a library-catalog service written in Python starts authenticating to the Claude API as a different identity. The machine has both a logged-in profile on disk and Workload Identity Federation environment variables, and nobody changed either.

The SDK version explains it. Current Anthropic SDKs resolve credentials in the same order as the Anthropic CLI (`ant`), minus the CLI's platform steps for Google Cloud, AWS, Microsoft Foundry and Amazon Bedrock. That leaves the API key, the auth token, an explicitly named profile, federation variables, and last the active or default profile on disk. The Python SDK before 2.0 tried the active profile before federation, so crossing 2.0 flips the winner from the profile to federation on this machine. The TypeScript SDK before 1.0 and the PHP SDK before 1.0 have the older order too, and that TypeScript range also tries a `default` profile ahead of federation.